# Troubleshooting: an AWS request fails at the Claude Code sandbox proxy

**Symptom.** You mask AWS credentials for sandboxed commands in Claude Code, so commands see placeholder values and the sandbox proxy re-signs their SigV4 requests with the real credential. One kind of request, such as a streaming upload, fails at the proxy and never gets a response from AWS.

**Cause.** The proxy can't re-sign three AWS request forms. The `sandbox.credentials.sigv4` setting has one key for each:

| Key | Request form |
| :- | :- |
| `streaming` | aws-chunked streaming uploads |
| `presigned` | presigned URLs |
| `sigv4a` | SigV4A asymmetric signatures |

Each key takes `"deny"` or `"passthrough"`. Under `"deny"`, the proxy fails the request. The setting is unset by default, which makes all three forms `"deny"`.

**What you can change.** To forward streaming uploads instead of failing them at the proxy, add this to settings.json:

```json
{
  "sandbox": {
    "credentials": {
      "sigv4": {
        "streaming": "passthrough"
      }
    }
  }
}
```

**What to expect afterwards.** The upload still doesn't succeed. With `"passthrough"`, the proxy forwards the request as it was signed, with the masked placeholder, and the tool receives AWS's own rejection. The change moves the failure from the proxy to AWS.

**Limits.** The setting affects only requests signed with a masked pair's placeholder access key ID. Its scope is user or managed settings, so put it in `~/.claude/settings.json` or in the settings your organization deploys.